Markdown to Word, the Claude marketplace plugin from Pagespool, is not limited to Word documents. Its main output is a .docx file that can be edited in Word, but the plugin can also produce an EPUB book of the same text, a format meant for reading on an e-reader.